Logged in to a remote host over SSH, a data analyst named Wen has opened her team's MCP servers in the terminal. She presses the right arrow to reach the next screen and the tab doesn't change.

In the MCP Inspector TUI, the Inspector's terminal interface, what the arrows do depends on focus. `Tab` and `Shift+Tab` move focus through the server list, the tab bar, the list and the details pane, in that order. The `Left` and `Right` arrows switch tabs when the tab bar is focused. A tab's letter also switches to it, such as `t` for Tools or `r` for Resources.

`Up` and `Down` select a server, move through a list or scroll the details, depending on the focused pane. `Enter` selects an item, executes a tool or fetches a resource. Wen presses `r`, tabs to the list, arrows down to a resource and presses `Enter` to fetch it.